The cold-start-interview skill of Anthropic's legal-clinic plugin (claude-for-legal repository) gives Claude three steps to take with the professor after the practice profile, the clinic's configuration file, is written. Claude shows the chosen supervision style (formal queue, flags or lighter-touch), explains what it means in practice, and asks "Right call?" It then shows the table of practice-area templates, the documents that the `/draft` command will know how to start, and asks "Missing anything?" Finally it offers a preview of `/ramp`, the student onboarding command, walking the professor through it as if a new student.